*Connection* is the Linked billing term for the result of a customer linking to a developer's OAuth app. It joins the customer's Claude organization to the customer's user profile, the record in the developer's organization that stands for that customer. Ownership sits with the customer's organization and not with the individual who approved the app, so the approver's departure leaves it in place. Linked billing is a beta feature of Claude Platform OAuth.